**We're moving an analyst to a different organization in Claude for Government. If I add `deploymentOrganizationUuid` to the configuration profile, will she start with a clean history in Claude Desktop?**

She won't. Claude Desktop keeps conversation history in the application data directory of the operating system account in use on the device, and on Claude for Government it doesn't split that history by organization or tenant. After the move she sees the same conversations and projects as before. The same happens when someone signs in to a second tenant from the same operating system account.

The `deploymentOrganizationUuid` key does separate local data by organization in other Claude Desktop deployments, but it does not apply to Claude for Government. Leave it out of your configuration profile.